Identical rounded cards that slice up the content, each sitting on the same soft grey shadow of `rgba(0,0,0,.1)`, are a recognizable pattern in AI-generated design. The pattern also includes a single border-radius applied to everything whatever its place in the hierarchy, plus decorative gradient washes. It suits some briefs, but it counts as a default and not a choice. The frontend-design skill in the GitHub repository anthropics/claude-plugins-official calls this combination the "SaaS-card kit."